Twice a quarter, the IT lead at an architecture firm copies the pass-or-fail result of each Claude security control into a slide by hand. She asks a developer to generate the slide from live data instead.

The Compliance API on Claude Platform has an endpoint for this, Security posture results. Once the Compliance API is enabled, a single `GET` request returns the firm's controls along with their results:

```
GET https://api.anthropic.com/v1/compliance/organizations/{organization_id}/security_posture
```

The controls are evaluated at the time of the request, so a slide built just before a meeting reflects the organization at that moment. One caption needs care: the response holds an entry for most of an organization's security controls, not for all of them. The slide therefore shouldn't be titled a complete inventory. The call needs a Compliance Access Key that covers the organization, with the `read:compliance_org_data` or `read:org_audit` scope.